**Why a running Claude Code session might still reach a removed host**

After someone removes an environment's access to npm, PyPI, or certain CDN (content delivery network) hosts, a Claude Code cloud session that was already running might continue to reach them. Network changes on Anthropic-hosted environments otherwise apply to existing sessions' proxied requests in about a minute. The exception arises because traffic to some package registries and some CDNs bypasses the agent proxy.